Priya runs the technical side of a small appliance repair company. Her manager wants customers to be able to phone in, send a text, or join a video call with a technician, and he has also asked about an automated assistant. The company has chosen SignalWire as its communications platform, and Priya would like help from Claude while she builds on it.

The Claude marketplace lists a plugin named SignalWire for this kind of work. Its stated purpose is building SignalWire voice, messaging, video, and AI agent applications, which matches the four things on her manager's list: calls, texts, video, and the assistant. Priya can find the listing at claude.com/marketplace/plugins/signalwire, where the description begins, "Build SignalWire voice, messaging, video, and AI agent applications".